**A 404 on a second channel removal**

If a script removes a Slack channel from Claude Tag successfully and then repeats the DELETE with the same `slch_` identifier, the repeat gets HTTP 404. There is no delay before this starts: the identifier answers 404 once the first request has returned. This is how Remove Slack Channel behaves, the beta organization endpoint of the Claude API at `DELETE /v1/organizations/claude_tag/slack_channels/{id}`.